Getting a 400 error right after pointing thinking-off code at Claude Sonnet 5.6 has a known cause, and trying other effort levels will not clear it. All five levels reject a thinking type of `"disabled"`, and the same holds for `"between_tools"`. The fix has two steps. First, remove the `thinking` field, which C# and Go name `Thinking`. Second, start from `low` in `output_config.effort`, the Messages API setting that controls how many tokens the model spends:

```json
"output_config": {"effort": "low"}
```